Back-office work that finishes itself, with only the outcome reaching the customer, is the goal that a Code with Claude session page attributes to freee. To get there, the company is rebuilding its product from the ground up, intending to become the software-as-a-service (SaaS) offering that AI finds easiest to use. The speaker who presented this effort in the session was Ryu Yokoji, freee's Co-Founder and CAIO.